Aisha, a freelance web developer, has set up Postgres on Supabase for a client's booking site, and her first attempt to connect ends in an error. She has two addresses to choose from and isn't sure which to use. She also wants a login for reporting that cannot alter any data.

The Supersql plugin in the Claude marketplace includes supersql-connect-database, a skill its listing sums up as "Database connection strings that work." A connection string is the text that tells a client how to reach a database. The skill covers Postgres on PlanetScale, Supabase, Neon, AWS RDS or one's own server. Its topics include the direct address or the pooler, TLS, a role that can only read, and connection errors. Aisha's address choice, her reporting login and her error message each fall under one of those. Claude reaching the database itself needs the Supersql app on her Mac.